Project deletion through the Claude Compliance API was extended on December 11, 2026 to projects in the new projects experience and to their files. The deletion reaches further than the project itself: its remote sessions are deleted too, and that can affect chats that continue in those sessions. Export anything you must keep before deleting.